**Why does August 31, 2026 keep coming up when people discuss Claude Fable 5.1 errors?**

It is the cutoff for one kind of 400 on Amazon Bedrock and Vertex. On Claude Fable 5.1, editing earlier turns of a conversation invalidates thinking blocks, and a request with edited history might or might not be rejected with a 400. On Bedrock and Vertex, that 400 applies to accounts and projects whose first use of Claude there was on or after August 31, 2026. Those that began earlier have no guarantee either way and might or might not get it.

Enforcement scope is decided per model, so do not apply this date rule to others. Claude Fable 5.2, for example, enforces the check for every account.